When a customer complains that an appliance-repair chat assistant lost the thread halfway through, the support engineer has to pick that customer's dozen Claude calls out of hundreds of interleaved traces. The C# backend currently leaves nothing but timestamps to go on.

The Anthropic C# SDK can set a conversation ID on the traced calls that belong to one conversation. `WithOptions` derives a client with adjusted options, and `OpenTelemetryRequest` holds the `ConversationId`:

```csharp
var conversation = client.WithOptions(options => options with
{
    OpenTelemetryRequest = new() { ConversationId = "conv_42" },
});
var message = await conversation.Messages.Create(parameters);
```

Here `client` is the existing `AnthropicClient`, `parameters` holds the message request, and `"conv_42"` stands for the chat's own identifier. The calls for that chat have to go through the derived `conversation` client, since that is the one that carries the ID.